Extra cost and slower responses are two things to budget for in a migration to Claude Sonnet 5.6, since reasoning on that model is permanently on. The `"between_tools"` type that stops up-front thinking on Claude Sonnet 5.5 is refused by Claude Sonnet 5.6 with a 400 error, so a developer has to limit the overhead another way. On the Claude API, that control is effort, and the recommended starting point for the migration is `output_config.effort` set to `"low"`.